**Q: I pushed an empty SSH allowlist in one of our admin sources, which I understood kills SSH in Claude Desktop outright. People are still connecting to a few hosts. What am I missing?**

Look at `managedSourcesBehavior` in your highest-ranked source. An empty `sshHostAllowlist` array normally turns Desktop SSH sessions off, but this value changes how the lists are read:

```json
{
  "managedSourcesBehavior": "merge"
}
```

With `"merge"` set there, Claude Desktop combines the `sshHostAllowlist` lists from every admin source and can allow a host that matches just one of them. An empty array in one source can therefore leave SSH sessions on for the hosts that another source lists. Check the list in each of your other admin sources for the hosts people are reaching.